Sandbox charts come last when self-hosted Claude Managed Agents goes back to its previous release on Kubernetes, and they wait for Helm to succeed on the old server chart, whose migration log is read during the deploy. Before that chart, the servers are stopped, and before the servers, every environment's dispatcher and sandbox pods. Earlier still, one thing is disabled because it could revert edits and restart stopped components. It remains disabled until all is running and the managing tool's source matches the deployment. That is automated sync, in Argo CD or a similar tool.